**Q: Windows machine, no Git Bash, no `pwsh` on PATH. What changed for me in Claude Code 2.1.327?**

Start-up got faster. When Windows has no Git Bash and no `pwsh` on PATH, Claude Code 2.1.327 checks PowerShell's standard install locations at once. That comes with a change in precedence: System32's `powershell.exe` now wins over a `powershell.exe` that sits earlier on PATH. If you placed another copy ahead of System32 on PATH, expect the System32 one to be chosen in this setup. Separately, the release sped up the PowerShell tool on Windows by up to about half a second per command.